On a very wide office monitor, a continuous improvement engineer notices that a report from Claude for Manufacturing stays in a centered column instead of stretching edge to edge. He asks what sets the width and the spacing between blocks.

Both come from the `.page` container in the plugin's artifact style guide, `shared/artifact-style.md`. The container is a flex column capped at `900px` wide, with `margin: 0 auto` centering it. The bordered panels inside are spaced by a `gap` of `1.25rem`, because the guide stacks panels with `gap` rather than margin. The container's own padding is `2rem 1.5rem`.

```css
.page {
  display: flex;
  flex-direction: column;
  gap: 1.25rem;
  max-width: 900px;
  margin: 0 auto;
  padding: 2rem 1.5rem;
}
```